`ErrSessionTerminated`, exported by the Anthropic Go SDK as `anthropic.ErrSessionTerminated`, can come up while you range over `runner.All()` on a session tool runner, the helper from `client.Beta.Sessions.Events.NewToolRunner` that runs custom tools for Claude Managed Agents. Match it with `errors.Is` and let it pass. Any other non-nil error counts as a real failure, which this loop handles with a panic:

```go
for _, err := range runner.All() {
    if err != nil && !errors.Is(err, anthropic.ErrSessionTerminated) {
        panic(err)
    }
}
```